# Decision guide: preparing campaign drafts and copy

The marketing-campaigns skill of the merchant agent in anthropics/commerce-agents gives Claude rules for the choices that arise while writing a campaign for an operator, the staff member making the request.

**Does the copy state a product fact?** The fact must come from the listing record, fetched with `get_listing`, or from the operator. A spec, a savings amount or a superlative that neither one supplies is left out.

**Does tone matter, with no brand voice saved?** Ask a single time, then keep using the answer.

**What should the draft aim at?** One audience intent and one measurable it is meant to move, handed to `stage_campaign` as the audience and the objective.

**Can the targeting be called set?** No. Targeting settings live in the host's system, so audience and placement are written as intent.

**Did the operator ask only for refreshed copy?** Then the budget stays untouched. The reverse also holds: a budget move includes no new copy.

**Does a running campaign already overlap the audience of the requested draft?** The draft is staged regardless, and Claude's text points out the overlap.

**Is the request a review or a change?** A review does nothing beyond reading the campaign figures. Drafts, copy changes and budget moves are staged.

**What is said at handover?** Claude is to state that scheduling, sending and spending happen in the host's campaign system once the change is approved.